List Tunnel Certificates, one of the Claude API's beta organization endpoints for MCP tunnels, is marked deprecated. It is a GET request on a tunnel's certificates path:

```
GET /v1/organizations/tunnels/{tunnel_id}/certificates
```

The same path serves the deprecated Create Tunnel Certificate endpoint, which differs in method, since creating uses POST while listing uses GET.